**If Claude for Teachers coaches me on today's lesson, how does it know what happened in my room? Do I write up a summary first?**

In the scheduled coaching routine shown in the "Every Day at Four" example, Claude works from a recording, not from a summary you write. Claude for Teachers reads the day's lesson from your TeachFX recording. Based on that lesson, it tells you what worked and what to adjust. The routine runs on a schedule you set; the elementary school teacher in that example chose every school day at four. Claude for Teachers is an Anthropic product, available free for verified US K-12 educators.